Suppose data sharing with Anthropic is already enabled for Claude Opus 5.6 on Claude Models on Google Cloud (Google managed), and you now want to adjust how prompts and completions are logged. Logging is a different setting, and the goal is to alter it while data sharing remains on. The `setPublisherModelConfig` request achieves that when its mask names the logging configuration:

```text
updateMask = loggingConfig
```